**Q: I keep seeing Lyrenth in the Claude marketplace. What does it actually do?**

Lyrenth is a plugin for reading web pages in a clean, token-efficient form. You give it any public URL, and it returns what Lyrenth calls an AIDocument: the page as clean Markdown, together with its title, its description and its structure. Navigation and boilerplate are stripped out during the conversion. The URL has to be public. The plugin can read one page at a time with its `read_url` tool or a batch of up to 20 with `read_urls`. The marketplace listing sums it up in one line: "Read any web page as a clean, token-efficient AIDocument."